# Loud breaks and quiet breaks: how Claude Sonnet 5.5 code fails on Claude Sonnet 5.6

Nine changes in Claude Sonnet 5.6 can break an application that was written for Claude Sonnet 5.5 on the Claude API. Sorting them by how they show up tells a developer where to look.

Seven of them surface as API errors:

1. Thinking can't be disabled.
2. Editing earlier turns returns an error by default.
3. Most nonstandard schema keywords return an error.
4. Computer use requires the toolset.
5. The advisor tool accepts fewer advisors.
6. Some MCP server names return an error.
7. Extended batch output isn't available.

The other two concern what comes back in a response.

The first affects code that ran with thinking off and has moved to adaptive thinking, the mode that Claude Sonnet 5.6 uses for every request. A response can now open with `thinking` blocks. That thinking is counted against `max_tokens` (`maxTokens` in Java and PHP, `MaxTokens` in C# and Go), and the progress updates that the model gives between tool calls are empty by default. Such code can break with no API error, so its response handling has to be updated.

The second affects structured outputs and strict tool use, the features that hold output to a schema. In rare cases the output doesn't match, and Claude Sonnet 5.6 can report the stop reason `schema_enforcement_failed`, a value that Claude Sonnet 5.5 doesn't return. On Amazon Bedrock the mismatch produces an error instead. The stop reason should be checked, and failures handled, before any JSON is parsed or any strict tool call is run.

Claude can check what would break, without changing any code, when it is given this command:

```text
/claude-api list what breaks moving to claude-sonnet-5-6. Don’t edit code.
```